**Abandoning a message thread turn in Java**

Until 2026-12-09, a canceled turn on an async message thread in the Anthropic Java SDK remained in progress until its response came, and the reply was then recorded in the thread. On Java 9 or later, version 3.19.0 made the turn end instead: its messages leave the thread's `messages()` and a new turn can go out immediately, except when the reply arrives at that same moment. There are two triggers. One is closing the `sendStreaming` stream before the response arrives; the other is canceling the future from `send` on a `BetaMessageThreadAsync` or `StructuredBetaMessageThreadAsync`.